# Design note: why a review case mirror follows `updated_at`

**Context.** A service keeps a local table of compliance review cases, read from the Claude API's beta List Review Cases endpoint (`GET /v1/compliance/review/cases`).

**Rejected option: polling on `created_at`.** That timestamp marks when Anthropic sent the case and when the time to respond began. A filter on it finds new cases, but later changes to a case that was already read go unnoticed.

**Chosen option: a watermark on `updated_at`.** This field changes when Anthropic sends the case, when the case closes, and when Anthropic sends a notice about it. The service stores the largest value that it has read and requests `updated_at[gte]` with that value, `order_by=updated_at` and `order=asc`. One query therefore surfaces new cases, newly closed cases and cases with a new notice. Rows are matched by `id`, every page is read, and the watermark advances only after the final page.

**Modeling status.** `status` is an object whose `type` is `open` while Anthropic waits for a response and `closed` once it has stopped waiting. The transition goes one way, because a closed case stays closed. A closed status includes a `reason` that never changes afterwards:

- `responded`: Anthropic recorded a response.
- `window_ended`: the time to respond ran out with no response.
- `ended_by_anthropic`: Anthropic ended the case before that time was over.

The reason column is free text rather than a fixed enumeration, since new reason values can appear and the service has to accept ones it does not know.